**How to measure an AI agent on an investment process**

These steps follow the practices that Anthropic's guide "The AI investment firm" attributes to leading investment firms.

1. **Record a baseline first.** Before an agent takes on a core process, note two things about the people doing it today: how long the work takes them and how often they get it right. The guide's example measures are days to close the books and hours to get from an earnings print to a position.

2. **Build a test set from real work.** Each core process gets its own test set, assembled by the team from work it really does.

3. **Score the agent.** Compare the agent's results with a human baseline or with a desired output. These scored tests are called evals.

4. **Use the scores to make decisions.** According to the guide, evals show when an agent can be trusted with more and which model should run a task.

5. **Rerun the same evals when a new model comes out.** The existing tests show whether the new release is ready to adopt. Firms compare its work with the work of the model they currently use.

6. **Upgrade or adjust.** Scores that hold lead to an upgrade. Scores that drop lead the firm to adjust its instructions and its skills (sets of instructions that Claude follows much like an employee would) and to test again. The cycle repeats until the new model meets or exceeds the performance of its predecessor.